A top 5 placement on the SWE Bench Verified benchmark is one of the results that Anthropic's customer story lists for Qodo, a company that builds code quality tools on Claude. The placement belongs to the company's command-line (CLI) agent, which follows intricate code paths to locate fixes for complex bugs, work that would cost engineers hours by hand. The agent's name is Qodo Command.